An outside lawyer handling separate client engagements wants each draft filed under the right one, while her in-house friend never sees any such prompt.

The policy-redraft skill in Anthropic's `regulatory-legal` plugin (anthropics/claude-for-legal) checks `## Matter workspaces` in the practice-level CLAUDE.md. When `Enabled` is `✗`, the default for in-house users, it uses practice-level context and the matter machinery stays invisible.

When workspaces are enabled and no matter is active, Claude asks which matter the work is for, offering this command or the reply `practice-level`:

```
/regulatory-legal:matter-workspace switch <slug>
```

With an active matter, Claude loads its `matter.md` for context and overrides, and writes outputs to:

```
~/.claude/plugins/config/claude-for-legal/regulatory-legal/matters/<matter-slug>/
```